HTTP 400 with the error code `workflow_run_open` is the reply to a client that tries to archive a thread of a dynamic workflow run while the run is still open, in Claude Managed Agents (beta). The code is found in `error.details.error_code`. The one exception is a thread that the server has already archived. A client has no need to make the request, because the server archives each of a run's threads itself, no later than the end of the run.